**Q: Why is Anthropic urging defenders to hunt for bugs in their own code with models? Is its outlook pessimistic?**

In its guide "Using LLMs to secure source code" (May 27, 2026), Anthropic stated its belief that it is getting easier for models to find and exploit vulnerabilities in code. It concluded that the work of defenders is to find and fix the vulnerabilities in their code before adversaries exploit them. Anthropic called that work "critical and high stakes," but its outlook was conditionally hopeful. Done right, it wrote, the work is the start of "a larger, more hopeful shift" in which defenders will be able to find and fix vulnerabilities before attackers exploit them.